**IP allowlist omissions and their effect on sessions**

An IP allowlist (beta) rejects requests to covered endpoints from unlisted addresses, so a gap can disrupt Claude Managed Agents (beta) in three ways:

- Without the people and scripts that stop an agent, they cannot interrupt a session, and it keeps running.
- Without the servers that send tool results or approvals, sessions waiting for them stay paused.
- Without self-hosted sandbox workers or the sandboxes they launch, sessions can stay queued or stop making progress.

For Managed Agents, allowlisting works only on the first-party Claude API.